# Troubleshooting: Claude changed something in Microsoft 365 without asking

**Symptom.** A write tool of the local Microsoft 365 connector for Claude Desktop, such as `outlook_create_filter`, ran with no approval prompt.

**Baseline.** By default Claude asks before each write call outside Auto mode. The prompt can offer an approval that lasts, so an earlier approval from the user may explain the call. Eleven tools never offer one: `outlook_delete_event`, `outlook_respond_to_event`, `outlook_set_vacation`, and the eight send tools.

**Cause 1: Auto mode.** A task in Auto mode can call write tools other than those eleven without a prompt from Claude Desktop 19.39161.1, and a Code session in Auto mode can from 20.12914.0. New Code sessions begin in Auto mode by default, even where `autoModeEnabled` was never set. The eleven still prompt on each call unless `toolPolicy` allows the tool.

**Cause 2: bypass permissions mode.** In a Code session in this mode, Claude Desktop 20.12914.0 or later calls every write tool except the eleven without asking.

**Fix.** `toolPolicy`, in the connector's `managedMcpServers` entry, is where administrators change a tool's approval state. Set each of the 31 affected tools to `"ask"`, ideally before devices update:

* 16 Outlook draft, label, filter, trash, and batch tools, including `outlook_batch_delete_messages` and `outlook_trash_thread`
* 11 file and list tools, including `sharepoint_delete_item` and `sharepoint_create_sharing_link`
* `onenote_create_page`, `onenote_delete_page`, `onenote_update_page`, and `teams_create_chat`

**If a blocked tool becomes available after the fix.** Remove its `"ask"` line. A rule of `"ask"` under the exact tool name wins over `"blocked"` for `"*"` or a wildcard, so blocked tools belong outside the list.